A payroll-entry assistant built on the Messages API gains desktop control through `computer_toolset_20260801`, and two old habits start failing. The app forces one particular tool on certain turns, and its shared client sends a streaming beta header on every request.

Both are unsupported with client toolsets, meaning the computer use tool and the browser use tool (`browser_toolset_20260801`). A `tool_choice` of type `tool` that names the toolset or one of its member tools returns an `invalid_request_error`. The usable types are `auto`, `any` and `none`.

The `fine-grained-tool-streaming-2025-05-14` beta header draws the same `invalid_request_error`, so it has to be removed from requests that declare a toolset. Streaming itself remains possible: each member's `input` arrives as one complete `input_json_delta`, and the interface should expect the parameters all at once.